**Q: I ran `/ip-legal:takedown --counter` and got a big box headed "BEFORE THIS COUNTER-NOTICE GOES ANYWHERE". What is it warning me about?**

That box is the counter-notice gate of the takedown skill in Anthropic's claude-for-legal ip-legal plugin, a warning shown before delivery. It tells you that a DMCA counter-notice does two things at once: it is a statement under penalty of perjury, and it consents to federal court jurisdiction. The gate describes signing as a jurisdiction admission. In its words, "You are consenting to be sued in federal court in the claimant's judicial district", or, if you are outside the US, designating a district. It also calls the counter-notice the step before litigation.